A customer who agrees to pay for Claude API usage inside another company's product may want a ceiling on what that company's app can charge each month. The person approving the app can set one, known as a monthly spend cap. Not every member of the customer's Claude organization can give the approval: it takes someone who holds either Admin or Billing as their role. These rules apply to Linked billing, which is in beta on the Claude API.